**Read-modify-write for `tools` and `mcp_servers`**

Read-modify-write is the pattern for editing the `tools` or `mcp_servers` array of a Claude Managed Agents session (beta) without dropping entries. Read the session with `GET`, alter the array locally, then write the complete array back with `POST`. It is needed because whatever array the update provides becomes the new value outright. A request holding just one added entry would therefore discard all the previous ones. The write step succeeds only on an `idle` session with no open workflow run.